**We're moving our Rust app from the direct Claude API to a cloud platform. Is that just a config flag on the `Client` we already have?**

It takes more than a flag. The Anthropic Rust SDK (currently in beta) provides a distinct client for every cloud platform it supports, and each one is gated behind a Cargo feature. Two steps get you there: turn on the platform's feature, then import the platform's module from `anthropic::platforms`. For the Google-managed offering on Google Cloud, that looks like this:

```bash
cargo add anthropic --features vertex
```

```rust
use anthropic::platforms::vertex;
```

The platform features are `bedrock`, `aws`, `vertex`, `google-cloud` and `foundry`. Between them they cover Amazon Bedrock, Claude Platform on AWS, both Google Cloud offerings and Microsoft Foundry.